Birdwatchers outside the founding team keep asking when they can log in to a sightings tracker with their Claude accounts. So far the developer has been adding a few of them by email address, one at a time.

That list covers testing only and holds up to 10 people. With Sign in with Claude, which is in beta, publishing the OAuth app is what opens it to any Claude user. Publish from the app's page in the Claude Console with **Submit for review** once sign-in is tested. Access widens when Anthropic approves the app and its status reads **Active**.

Four cases depart from this standard route, so check them first: the app also offers Linked billing, only the organization's members sign in, Anthropic invoices the organization, or the organization's default workspace is in the EU.